**Q: I've collected Claude's todos into a dict from the Agent SDK stream. What's a sensible summary to print for users?**

Show two counts and one line per task. Count tasks with status `completed` out of the total, count those `in_progress`, and for an in-progress task print its `activeForm` label instead of its `subject` when that label exists. In Python:

```python
completed = len([t for t in self.tasks.values() if t["status"] == "completed"])
in_progress = len([t for t in self.tasks.values() if t["status"] == "in_progress"])
print(f"\nProgress: {completed}/{len(self.tasks)} completed")
print(f"Currently working on: {in_progress} task(s)\n")

for task_id, task in self.tasks.items():
    text = (
        task["activeForm"]
        if task["status"] == "in_progress" and task.get("activeForm")
        else task["subject"]
    )
    print(f"{task_id}. {text}")
```

`self.tasks` is keyed by task ID and filled from `TaskCreate` and `TaskUpdate` activity. Redraw the summary on every change.